**Am I right that the GIS Cloud connection for Claude can run real SQL and spatial analysis on my data, and not just draw pictures?**

That's correct. The GIS Cloud MCP server, which is the component that gives Claude its tools for working in GIS Cloud, lets Claude run spatial analysis and structured SQL over your data. It handles the visual side as well: Claude can create maps and layers, style them, and render live interactive maps. At the level of individual map features, Claude can add new ones, edit existing ones and query them. So querying, analysis and cartography are all available through the same server.